A missing app-protection policy is the most common cause of employees being signed out right after signing in to Claude for Intune, the managed Claude app for iOS on Enterprise plans. Admins verify six things. An iOS/iPadOS policy includes the custom app `com.anthropic.claudeforintune`. It is assigned to a user group containing the employee. No excluded group or assignment filter omits them. It applies to all device types, not only Intune-managed devices. The employee has a Microsoft Intune license. About 30 minutes have passed since the last change.